**Task folders in `local-agent-mode-sessions`**

`local-agent-mode-sessions`, inside the Claude Desktop data folder, contains one folder per Cowork (local mode) task. Each task folder holds that task's transcript, uploaded files, and outputs. With the HIPAA configuration applied, Claude Desktop deletes a task folder automatically once the task has been inactive for longer than `cleanupPeriodDays`, a Claude Code setting that defaults to 30 days. There is one exception: task folders for background sessions that Dispatch created stay until someone deletes them.